**Decision guide: which event answers which question about a workflow run**

Dynamic workflows in Claude Managed Agents (beta) let an agent start a run whose work is spread over server-created threads and optionally divided into declared phases. Several events describe the run, and each answers a limited question.

**To show where the run is,** use `workflow_run.phase_started` and `workflow_run.phase_ended`. Identify phases by `id`, because two may share a name, and connect an end to its start with `phase_started_id` instead of list position. These events say which phase is open. They don't say that its work finished.

**To draw a progress bar,** be wary of the `phases` list as a denominator. It may be empty. The current behavior (list order, one at a time, at most once each) is not an API promise, so expect overlapping phases, unlisted phases that start, and listed ones that never start and send nothing, even when the run completes.

**To log why a run failed,** read `result.error` on `workflow_run.status_ended`. It exists only when `result.type` is `"error"`, and there is no `error` at the event's top level. Its `message` is safe to log, being a brief server-written sentence free of run content, and its `type` classifies the failure.

**To detect trouble with the model, an MCP server or credentials,** watch for `session.error` on the failing thread's stream. Don't mark the run as ended on that event. The run ends only if a thread fails as a result and the workflow lets the failure end it, in which case the error type is `program_error`.

**To assign blame,** don't rely on `program_error`. The same value covers failed workflow code, a thread failure or thread creation failure that the workflow let end the run, and a broken workflow rule that isn't a limit.